"Impactful Cell Engineering" is the under-constrained example in the Parameter Fixation Strategy skill of Anthropic's bio-research plugin. Nothing specific is fixed, and the problem is paralysis from too many options. The skill's solution is to fix one meaningful constraint, in one of three ways: fix the CAR-T platform and find its best applications, fix autoimmune disease and find the best cell engineering approach, or fix a specific rare disease and let methods emerge.